**How a preference carries from Tuesday to Thursday**

Suppose a user states a preference to Claude on Tuesday, and Claude writes it down. On Thursday the user opens a fresh conversation and doesn't repeat it. Claude still has the preference, because the saved note was quietly placed in context ahead of the first message, even though the rest of Tuesday's chat is absent. This mechanism is called written memory, a name that keeps it separate from parametric memory, the knowledge held in the model's weights.